**Questions and Answers on Sprinto Tool Names**

These questions concern tools listed for the Sprinto plugin in the Claude marketplace.

**Two tool names end in CHECK. Do they belong together?**
They fall in different areas. `action__ADD_CUSTOM_CHECK` sits with the check and monitor tools, alongside `action__ADD_PROGRAMMABLE_MONITOR` and `action__ADD_MONITOR_EXCEPTION`. The other, `action__ADD_MANUAL_BG_CHECK`, is one of the people and access tools.

**Which other Sprinto tools deal with people and access?**
Besides `action__ADD_MANUAL_BG_CHECK`, the list has `action__ACCESS_USER_REVIEW_ACTION`, `action__ADD_STAFF_ROLE` and `action__ADD_SYSTEM_GROUP_MEMBERSHIP`.

**Is there a Sprinto tool that mentions an audit by name?**
Yes. `action__ADD_CONTROL_TO_AUDIT` does, and it belongs with the control, framework and audit tools. Its companions in that group are `action__ADD_CONTROL_FRAMEWORK_MAP` and `action__ADD_FRAMEWORK_PRINCIPLE`.

**Where does vulnerability scanning appear?**
It appears in `action__ADD_VULNERABILITY_SCANNING_PROVIDERS`. Since the name ends in PROVIDERS, it groups with the vendor and provider tools, which also include `action__ADD_VENDORS` and `action__ADD_VENDOR_DOCUMENTS`.

**How many of the tools on this page start their action name with ADD?**
Thirteen Sprinto tools are named here, drawn from four groups: three for checks and monitors, four for people and access, three for controls, frameworks and audits, and three for vendors and providers. Twelve of them use ADD. The single exception is `action__ACCESS_USER_REVIEW_ACTION`.